**Research depth in the Common Room weekly prep brief**

The Common Room plugin is a partner-built plugin in Anthropic's knowledge-work-plugins repository on GitHub. It connects Claude to Common Room's MCP server and includes a skill named weekly-prep-brief, which prepares a sales rep for the week's meetings. A reference file for that skill, the briefing guide, tells Claude not to research every meeting equally. Claude instead calibrates depth to the type of account, using three levels: Full, Standard and Minimal.

Four account types receive Full depth, each with its own scope or emphasis. A strategic account, meaning a large one with high ARR (annual recurring revenue), gets research on the account and on all attendees. An active opportunity, meaning an account with an open deal, gets full research with emphasis on deal signals. An account whose renewal falls within 90 days also gets full research, but the emphasis moves to risk and health signals. A brand new prospect being met for the first time gets full contact and account research, and the guide gives its reason in three words: "first impressions matter".

The two lighter levels each apply to one account type. Standard depth is for a routine call with a mid-market customer, and it consists of abbreviated account research plus the key attendee. Minimal depth is for a quick check-in with a small account, and it is limited to 3-4 bullets and a single attendee.

Attendee coverage shows the difference among the levels clearly: all attendees for a strategic account, the key attendee at Standard depth, and a single attendee at Minimal depth.